For the Messages API, model availability and zero data retention (ZDR) eligibility are two separate questions with different answers. The API, which prompts Claude directly through `/v1/messages`, is available on every model without exception. Its ZDR eligibility is not stated the same way for all of them, because restrictions apply to the models designated Covered Models. Confirming that a model accepts Messages API requests therefore does not confirm that those requests are free of ZDR restrictions.